A competitor's positioning strategy and emotional appeals come to light, says Anthropic's competitive-brief skill, when its messaging is read as a story. The reader looks for an enemy (status quo, legacy tools, complexity), a hero (customer, product or team), a promised before-and-after change, and the consequence of not acting. These four elements carry the labels Villain, Hero, Transformation and Stakes. Within the marketing plugin of the knowledge-work-plugins repository, the method is called Narrative Analysis.